A river-monitoring startup wants analysts to ask Claude about sensor readings held on an in-house MCP server. The developer installs the chart, and Helm reports only that a hook failed.

The detail sits in the setup Job of the Claude Enterprise MCP tunnel install. Its log holds the real message:

```bash
kubectl -n mcp-tunnel logs job/mcp-tunnel-setup
```

The developer looks that message up among the MCP tunnel setup errors and corrects the cause. If the Job's pod never started, describing the pod names what to correct:

```bash
kubectl -n mcp-tunnel describe pod <pod>
```

Next comes running setup again; that procedure states when to use `helm uninstall`. Throughout the recovery, the `mcp-tunnel` Secret and its namespace must not be deleted, because the Secret can hold a certificate authority (CA) that is already on the tunnel. Both commands assume the default install name, `mcp-tunnel`.